A newsletter scheduling agent on `claude-opus-5` pressed "Publish" in a web editor, yet the conversation shows no result for that click. The response had hit its token limit partway through, and the developer assumed nothing from that turn had run.

His tool runner, in Anthropic's Python SDK, had early start enabled through `stream=True` and `run_tools_eagerly=True` (in the TypeScript SDK, `stream: true` and `runToolsEagerly: true`). Early start lets a call from the beta browser or computer toolset begin while the response is still streaming.

A call that has started can't be taken back. If the response is then cut off, for example at `max_tokens`, or his loop stops early, the action still occurs and Claude never reads its result. After such a cutoff he should check the editor's actual state. Without early start, the runner runs a turn's calls only after the response ends.